Bearer tokens serve as an alternative to AWS credentials when authenticating to Claude on Amazon Bedrock's `bedrock-runtime` endpoint. They fit corporate environments in which teams need access to Bedrock without managing three things: AWS credentials, IAM roles and account-level permissions. The Anthropic SDK can read a token from the `AWS_BEARER_TOKEN_BEDROCK` environment variable or receive it in client code.